Weekends and holidays move estimated tax deadlines by a day or two each year, so an old schedule should not be reused without confirming the current year's dates. For the 2025 tax year, April 15, 2025 was set for Q1 (Jan 1–Mar 31) and June 16, 2025 for Q2 (Apr 1–May 31). Q3 (Jun 1–Aug 31) has a due date of September 15, 2025, and Q4 (Sep 1–Dec 31) has January 15, 2026. The schedule and its caveat appear in the tax-season-organizer skill of Anthropic's Small Business plugin.